The social-content-engine skill in Anthropic's small-business plugin begins a later run from the content calendar already on file, according to its worked example about the fictional HVAC company Okonkwo Mechanical. In Run 2, three weeks after the first session, the calendar "is opened first, not rebuilt." The owner then gets a status report in three lines:

```
Since we last talked:
  Published:      6 posts (Jul 8 – Jul 25)
  Still queued:   2 posts (through Jul 29)
  Gap starting:   Jul 30
```

The gap date is the first day after the queued posts run out.